A developer evaluating a product-description generator shares rate-limit quota with other teams. Whenever another team's job spikes, his eval fills with zero scores, because the runner fires every request it can and retries failures immediately.

In the `/claude-api hillclimb` workflow, which improves a Claude-powered app by rerunning a fixed eval after each change, high parallelism is recommended. The runner's concurrency should be maxed out up to the rate limit, since the loop's cadence depends on how fast each pass finishes.

That advice carries a condition: retries must back off with jitter, meaning randomized waits between attempts. In a shared-quota environment, maxed-out concurrency combined with a hot retry loop converts someone else's burst into your own zero scores. The fix for the description generator is to add backoff with jitter to the runner's retries and then keep concurrency at the maximum.